**Dialogue: should the hardest cases go into the train set?**

Two engineers are preparing to hillclimb an eval for a summarizer built on the Claude API. In each round an analyzer examines results on the train set to guide a change, and a held-out test set shows whether the change generalizes.

**Mara:** I sorted the baseline by score. Let's make the bottom third our train set, since that is where the failures are.

**Tobias:** Then train and test stop being the same population. The split has to be a random draw, stratified by `tags[0]`, the first tag on each case. Baseline score can't play any part in it.

**Mara:** What goes wrong if it does?

**Tobias:** Two things. First, the analyzer sees only pathological cases, so what it fixes is the tail and not the population. Second, regression to the mean. Cases selected for low scores come back higher on a re-run purely by chance, and we would count that as progress.

**Mara:** Would we notice?

**Tobias:** Late. The symptom is a train score with a healthy gain while the held-out score sits flat.

**Mara:** My worry is that a random train set wastes the analyzer's attention on cases that already pass.

**Tobias:** It can still focus on the failures within train. The rule governs how the split is drawn, and it leaves the analyzer free to choose what to study inside its half.

**Mara:** How do we verify the draw?

**Tobias:** At baseline, compare the train mean with the test mean. They should agree within noise. If they disagree, we re-draw, and we do it before round 1.